**Platforms that hold their own user profiles**

A user profile gives an end customer an ID that your requests to Claude carry for attribution. On some cloud platforms the profiles live in an Anthropic organization elsewhere and must be connected by a link. Two platforms work without that arrangement: Claude Models on Google Cloud (Anthropic managed) and Claude Platform on AWS. On each, you create profiles in the organization you have on that platform, and no link is required as long as that organization created them. Profiles created by a different organization are a separate case, and the no-link rule doesn't cover them.

The platforms differ in how the creation call authenticates. Claude Models on Google Cloud (Anthropic managed) takes Google Cloud credentials, and an API key is not the credential to use. You reach it through the latest version of its SDK client or through the organization-level base URL. Claude Platform on AWS uses its own base URL and authentication, and the principal making the call must have the user profile IAM actions.

Sending the ID looks the same on both. The value goes in the `anthropic-user-profile-id` header, and passing it to the SDK's user profile argument sets that header for you.

The two also share a procedure for zero data retention (ZDR). To offer ZDR to end customers on either one, you open the Verification Portal and accept the **Platform Zero Data Retention terms**.

Google Cloud has a second offering with a similar name, Claude Models on Google Cloud (Google managed). Its setup differs, because each project that sends IDs is linked first.